**Why polling windows must overlap**

A new call in a local session (a Claude Enterprise session on a user's machine) becomes queryable in the Compliance API only after a short processing delay. If each poll begins exactly at the previous run's time, a session whose final call was indexing at that moment is never returned by a later run, and no error signals the loss. Reaching back a few minutes before the previous run's start avoids this. The overlap yields repeats, so deduplicate sessions by `id`, fetch their transcripts again, and deduplicate messages by `id`. The list filter that carries this bound is `updated_at.gte`.